At a publishing house, Daniel maintains an internal admin tool written in Go. He has been hand-writing HTTP requests to register, inspect and retire the callback addresses that his Anthropic organization uses, and he would rather call typed methods.

The Anthropic Go SDK offers them in the beta service `client.Beta.Organization.Webhooks`, which manages organization webhook endpoints under /v1/organizations/webhooks. Its six methods replace his raw requests:

- `New` creates an endpoint.
- `Get` reads one endpoint.
- `Update` changes one endpoint.
- `List` returns a page of endpoints.
- `Delete` removes one endpoint.
- `RegenerateSigningSecret` regenerates an endpoint's signing secret.

Daniel calls `New` and `List` with a context and a params value. The other four act on a specific endpoint, so they also take its `webhookEndpointID` string between those two arguments.